**Q: I want Claude Code to load both `CLAUDE.md` and `AGENTS.md`. My `CLAUDE.md` already `@`-imports `AGENTS.md`, and I believe it won't be loaded twice. Is that right?**

That's right. Set the `instructionFiles` option of Claude Code's built-in agents-md plugin to `claude-md-and-agents-md`, and every `AGENTS.md` is loaded beside `CLAUDE.md`, up and down the directory tree.

The plugin skips duplicates. A file that `CLAUDE.md` already `@`-imports is not loaded a second time, and the same holds when `CLAUDE.md` is a link to that file. To recognise a duplicate, the plugin compares files by path first and then by content.